A public aquarium's developer built an agent that turns tank sensor exports into a water-quality summary. The keepers want it every Monday, so a calendar reminder tells the developer to start the run by hand, and during vacations no summary appears.

Claude Managed Agents has a feature for this kind of repeating job: scheduled deployments. A scheduled deployment runs an agent on a recurring cron schedule, which is a timetable written as a pattern, such as once a week on a given day. The agent is the definition the developer already has: the model, system prompt, tools, MCP servers and skills. With the Monday timing expressed as a cron schedule, the schedule starts each run and the reminder is no longer needed.

Scheduled deployments are part of Claude Managed Agents, which is in beta under the beta header `managed-agents-2026-04-01`.